**We just closed a survey and I have one big CSV. Leadership wants slides, a written report and the data. Do I need to build each one separately?**

No. With file creation, Claude can read one dataset and produce several coordinated deliverables that tell a consistent story. A single CSV with hundreds of survey responses can become three files:

- a PowerPoint presentation with key findings and visualizations
- a detailed PDF report with an executive summary and recommendations
- an Excel workbook with organized raw data and analysis tabs

Each file keeps professional formatting and opens directly in Office or Google Workspace. Upload the CSV and name the three formats you want in your request.